**Q: Writing the Claude Desktop on 3P config myself instead of exporting. Which keys are always required for Claude Models on Google Cloud (Anthropic managed), whatever auth we pick?**

Four keys apply to every authentication method:

- `inferenceProvider`: set it to `anthropicGoogleCloud`.
- `inferenceAnthropicGoogleCloudProjectId`: your Google Cloud project's ID or its number. When the ID has a colon in it, use the number.
- `inferenceAnthropicGoogleCloudWorkspaceId`: your Claude workspace ID, the one beginning with `wrkspc_`.
- `inferenceCredentialKind`: names the method, with the value `interactive`, `vendor-profile` or `helper-script`.

On top of these, your chosen method adds its own keys, such as an OAuth client, a file path or a script path.